A math tutoring app uses extended thinking, the Claude API feature that returns the model's reasoning in thinking blocks. Students never see that reasoning: the app streams it, throws the text away and shows only the answer. The developer wants the stream to move faster.

The `display` field for extended thinking, launched on March 16, 2026, lets the app skip that content. The setting is:

```
thinking.display: "omitted"
```

With it, responses still contain thinking blocks, but each block's `thinking` field is empty. Leaving the content out makes streaming faster. The `signature` in each block is preserved for multi-turn continuity, which matters when a student asks follow-up questions in the same conversation. The developer should not count on savings from this change, because omitting thinking content leaves billing unchanged.